**Q: Everlaw, Aurora, TopCounsel, Courtroom5, Lawve AI: which Claude for Legal plugins use these, and for what?**

All five are customer-subscription connectors in Anthropic's Claude for Legal, so each needs your own account and API key. Everlaw brings e-discovery productions, tagged sets and chronologies to `litigation-legal`, and Aurora gives the same plugin clinic-style matter management and calendaring. TopCounsel handles matter routing and the outside counsel panel for three plugins: `commercial-legal`, `corporate-legal` and `litigation-legal`. Courtroom5 supports a self-represented litigant workflow in `legal-clinic`. Lawve AI supplies contract review assist and clause libraries to `legal-builder-hub`.